**Q: m5-onboard flashes at a pretty conservative speed. Bumping esptool to 921600 baud should cut the wait, shouldn't it?**

It shouldn't be raised. The m5-onboard skill in Anthropic's cwc-makers plugin rules out 921600 on both kinds of M5Stack board. Its `flash.py` runs:

```
esptool write_flash 0x0 <image>
```

Boards with a USB-UART bridge use 460800 baud. Native-USB ESP32-S3 boards use 115200 baud with `--no-stub`.

According to the skill, the CH9102 bridge loses sync on `erase_flash` at 921600, and it describes this as a real failure: "not theoretical — it fails". On native USB, the path that loads a stub and raises the baud rate produces "Lost connection" mid-flash. The skill says 115200 with no stub is counterintuitively faster end-to-end because it never fails.